During an outage, an incident-response chat brings in a monitoring vendor's MCP server once the on-call engineer knows which system failed. The vendor updates its tool catalog often, and the developer wants the set to hold steady until the incident is closed.

The Claude API made this possible in beta on September 22, 2026, through two beta headers sent together: `inline-tools-2026-09-15` and the MCP connector's `mcp-client-2026-09-15`. The first lets a `tool_addition` block in a mid-conversation system message carry a tool definition. With the second as well, that definition can be an MCP toolset.

The response then records each server's fetched tool list in an `mcp_tool_listing` block. Sending that block back on later requests pins the list. The chat application should keep the block and return it for the rest of the incident, so Claude works from the tools first fetched.